After a product manager at a travel-booking company reorders the backlog, her developers grumble that priorities shift without reason and that her weekly notes are vague. The stakeholder-update skill in Anthropic's Product Management plugin gives four tips for engineering updates. First, link to specific tickets, PRs and documents, because engineers want to click through for details. Second, explain why priorities changed, since "Engineers are more bought in when they understand the reason." Third, be explicit about what is blocking them and what the writer is doing to unblock it. Fourth, leave out information that does not affect their work, so as not to waste their time. In her next note she would state why the backlog moved, attach the ticket links, name each blocker with her action on it, and cut the unrelated news.